**Some spans from Claude for Word point to a parent span that never showed up in our OTEL collector. Is the collector dropping data?**

Not necessarily. This pattern appears when a user closes or reloads the Claude for M365 task pane in the middle of a turn. Usually the turn's root span, `agent.query`, which carries the prompt, still reaches your custom OpenTelemetry collector, marked with an error status. When it doesn't, you lose the prompt, and the turn's other spans name a parent that never arrives.

Delivery at that moment is best effort. Some Office apps close the pane without notifying the add-in, so nothing is sent then. Browsers also cap requests sent during the close at 64 KB in total, and a span that doesn't fit is not sent.